**Pull request description: make the effort sweep's levels configurable**

*Why.* Our Python script for comparing Claude API effort levels hard-codes `("low", "medium", "high", "xhigh", "max")`, as Anthropic's example does. Effort sets how many tokens Claude spends on a response, and the available levels vary by model: only some models support `xhigh` and `max`. This change lets the caller drop a level that the model lacks.

*Change.*

```python
import time
import anthropic

client = anthropic.Anthropic()

def sweep(prompt, model="claude-opus-5-6",
          levels=("low", "medium", "high", "xhigh", "max")):
    for effort in levels:
        started = time.monotonic()
        response = client.messages.create(
            model=model,
            max_tokens=16000,
            output_config={"effort": effort},
            messages=[{"role": "user", "content": prompt}],
        )
        seconds = time.monotonic() - started
        details = response.usage.output_tokens_details
        thinking = details.thinking_tokens if details else 0
        output = response.usage.output_tokens
        print(f"{effort}: {output} output, {thinking} thinking, {seconds:.1f}s")
```

*What stays the same.*

- Within one call to `sweep`, `effort` is still the only value that differs between requests. The model (default `claude-opus-5-6`), the prompt and `max_tokens=16000` are fixed for the whole loop.
- Timing still brackets each request: `started` is taken from `time.monotonic()` before `client.messages.create`, and `seconds` is computed after it returns.
- The printed line still reports output tokens, thinking tokens and time for every level.

*For the reviewer.* I kept the guard on `output_tokens_details` on purpose. Thinking tokens are read from `response.usage.output_tokens_details.thinking_tokens`, and the script counts them as 0 when the details are empty. Output tokens need no such check and come from `response.usage.output_tokens`.

*Usage.* For a model that has neither top level, pass its ID as `model` along with `levels=("low", "medium", "high")`.